**Negotiating an MCP extension with a peer on `2025-11-25`**

Using an extension on Model Context Protocol (MCP) version `2025-11-25` or older takes the same identifiers and settings objects as on newer versions, and only the location changes. The client puts this under `params`:

```json
"capabilities": {
  "elicitation": {},
  "extensions": {
    "io.modelcontextprotocol/ui": {
      "mimeTypes": ["text/html;profile=mcp-app"]
    }
  }
}
```

The server replies with this under `result`:

```json
"capabilities": {
  "tools": {},
  "extensions": {
    "io.modelcontextprotocol/ui": {}
  }
}
```

These two blocks, at `params.capabilities.extensions` and `result.capabilities.extensions`, belong to the `initialize` request and the `initialize` response.